**Claude stopped working for our whole company on the Enterprise plan. Who is actually allowed to turn it back on?**

Three kinds of people can take the steps to resume usage on a Claude Enterprise plan: Owners, Primary Owners, and anyone in a custom role whose Billing permission is set to "Can manage". If you hold none of those roles, find someone who does. The fix they apply depends on how the plan is billed. On a self-serve plan they buy more credits or raise the spend limit. On a sales-assisted plan they raise the limit, or usage comes back when the next billing period starts. A new organization billed through AWS Marketplace may need to ask support for a higher organization limit.